Getting set up, working with alarms and timers, and being honest about limits are three separate jobs, and the Superclock plugin in the Claude marketplace gives each one its own skill. Setup belongs to `superclock-onboarding`, alarm and timer work belongs to `superclock-alarms`, and the account of what Superclock is unable to do belongs to `superclock-cannot-do`. Those three make up the plugin's listed skills.